The per-session socket is how Claude Code carries cross-session messages between sessions on the same machine. Each session with messaging enabled gets an inbox socket on that computer, and other local sessions deliver their text to it. These same-machine messages never pass through Anthropic servers. A session stops receiving them when its `crossSessionInbound` setting is `refuse`:

```json
{
  "crossSessionInbound": "refuse"
}
```